The Enterprise Admin Console is ignored by Claude Code on a computer that has Claude Code managed settings, such as `managed-settings.json`, and a Claude Desktop third-party (3P) administrator has two ways to change that. The first is removal: move the settings into the console, then remove all of them, after which no Claude Code settings are deployed to the computer. The second is to keep the managed settings and name the organization in them. Choose the second when you need a setting that the console can't set, or when you want to require the sign-in.